**Which values files do I use for a Kubernetes rollback of self-hosted Claude Managed Agents, and where do they go?**

Use the ones from before the upgrade. An old server can't start with a setting that belongs to a later release, so the current files aren't safe to reuse. The order is:

1. Save a copy of the new release's values files, since repeating the upgrade overwrites them.
2. Place the old server values file, along with each old sandbox values file, in the top directory of the old release's archive.

The old files still need edits before you deploy them, because they can give back access that you took away later. Carry over changes such as the current `auth.issuers` value and any replaced credentials.